By default, the output stream of Claude Code leaves out the text and thinking blocks of a foreground subagent. A script that needs to rebuild each subagent's transcript has two switches with the same effect: the environment variable `CLAUDE_CODE_FORWARD_SUBAGENT_TEXT` and the CLI flag `--forward-subagent-text`. Once forwarding is on, those blocks show up as `assistant` and `user` messages that carry a `parent_tool_use_id` value.

```bash
claude -p --output-format stream-json --verbose --forward-subagent-text "query"
```

Using the flag takes Claude Code v2.1.211 or later, print mode (`--print` or `-p`), and `stream-json` as the output format.